The `search-strategy` skill, part of the enterprise-search plugin in the GitHub repository anthropics/knowledge-work-plugins, treats empty results differently depending on how widespread they are. If one connected source returns no results, Claude is told to try broader query terms, remove date filters and try alternate keywords. If all sources return nothing, the instruction changes, and Claude suggests query modifications to the user.